Getting a company's name to print correctly on Claude Team plan invoices, when it differs from the payment method's name, takes two actions by an organization Owner in Organization settings > Billing. First the Owner checks "Use a different name on invoices" while adding or updating the payment method. Next the Owner types the company name into the field labeled "Bill to".